**Rollback to the old CA and the in-use list**

A rollback to the old certificate authority (CA) on a Claude Enterprise MCP tunnel can leave a proxy serving a certificate from the new CA, and proxies on added hosts are included. While that is possible, the new CA's fingerprint belongs on the list of CAs in use, which keeps it from being revoked. The alternative is to finish going back to the old CA on each host first. On research preview tunnels, the rule applies from release 3.0.0.